# `structured_content` on an MCP tool result

`structured_content` is the field of a Model Context Protocol (MCP) tool result that holds data the client application can use directly. To demonstrate this, the Rust client in the "Build an MCP client" tutorial, docs version 2026-07-28, checks whether the value is an array and, if so, prints how many items the tool returned. The note is added to `final_text`, the list of strings that makes up the client's output.

```rust
if let Some(Value::Array(items)) = &tool_result.structured_content {
    final_text.push(format!("[{name} returned {} items]", items.len()));
}
```